**My MCP App isn't on the Artifacts page in Claude and I'm getting no error anywhere. Where's the log?**

Claude shows no error when it leaves an MCP App off the **Artifacts** page (claude.ai/artifacts), so you troubleshoot by elimination. Refresh the connector's tools list first: go to claude.ai/customize/connectors/yours, select the connector, open the three-dot menu and click **Refresh tools list**. Without that step, a new or edited global entry point (the mark on a tool that lets Claude list its app there) can take up to about two hours to appear.

If the app is still missing, check each listing condition in turn: the marked tool's `_meta` in `tools/list`, the type of connector, the user's account, and the user's organization.